**We deploy Claude Desktop with our own model provider. What controls web fetch in Cowork?**

*Admin here. Do the Manual mode link rules and approval prompts apply to our users?*

They don't. When an organization deploys Claude Desktop with its own model provider, the usual Cowork rules about which links Claude fetches without asking, and which it asks about, don't apply. The admin's list of allowed hosts decides which pages Claude can fetch.

You can instead set up a connector that fetches pages for Claude. In that setup the connector decides which pages Claude can fetch, and the list of allowed hosts does not. One behavior that does carry over to your deployment is how Claude Desktop handles links that users click in the preview of an HTML file that Claude wrote.